**Writing a parser that doesn't break on missing fields**

A DevOps engineer has been scraping the text output of Claude Code's plugin list with regular expressions, and he wants something sturdier for his setup checks. `claude plugin list --json` gives him structured data: an array containing one object per installation.

Four fields are always present: `id`, `version`, `scope`, and `enabled`. The boolean `enabled` says whether the plugin is on in his merged settings. An object's guaranteed part looks like this:

```json
{
  "id": "formatter@my-marketplace",
  "version": "1.0.0",
  "scope": "project",
  "enabled": true
}
```

Everything else, such as `installPath`, `errors`, or `installedAt`, shows up only when it applies, so his script must treat those fields as optional. One caveat for the parser: adding `--available` changes the top level from an array to a single object.